An Anthropic federation rule for v2.0 Microsoft Entra tokens doesn't need a tenant check to stay within one tenant, since the issuer URL handles that; matching `tid` is extra defense in depth. The real decision is the scope of Claude API access. To admit all workloads sharing a single app registration, match the caller's client ID in `azp`, though for a managed identity that value is unique and narrows access just as the object ID does. To admit exactly one managed identity, use the default claim, `oid`.